**Reading unusual outcomes and missing timings for hooks**

A command hook that never launched shows `failed to start` in the Claude Code debug log, and one that ran out of time shows `timed out after <N>ms`. The endings `cancelled` and `moved to the background` can also occur on the timed `Hooks:` lines of v2.1.296 or later. An entry with no duration at all is normal on certain events, such as `PreCompact`, `SessionEnd` and `Notification`, where the hook instead logs a `completed with status` line.